Marcus works on several branches at once in separate worktrees of the same repository. He often corrects his assistant in passing and has no patience for writing each correction down somewhere.

Auto memory in Claude Code covers this. Unlike CLAUDE.md files, which a person writes, auto memory is written by Claude. It holds learnings and patterns: Marcus's preferences, the corrections he gives, and project context that Claude can't derive from the code. Claude learns from those corrections without manual effort on his part.

The scope suits his setup too. Auto memory is kept per repository and shared across worktrees, so a lesson noted in one worktree is available in the others, in sessions where auto memory is on. Subagents can also maintain auto memory of their own.